# Troubleshooting: Equal Input Prices, Unequal Cache Bills on Claude Fable 5 and Fable 5.1

**Problem.** Two services run similar cached workloads on the Claude API, one on Claude Fable 5 and one on Claude Fable 5.1. A cost sheet predicted matching totals, yet the Fable 5 service pays four times as much for cache hits (reads of a prompt prefix from the prompt cache).

**Cause.** The sheet copied one row to both models because their base rates match. Claude Fable 5.1, Mythos 5.1, Fable 5 and Mythos 5 all charge $10 for input and $50 for output per million tokens (MTok). Their cache reads differ. Fable 5.1 and Mythos 5.1 price a hit at 0.025x base input, or $0.25 / MTok. Fable 5 and Mythos 5 use the standard 0.1x, or $1 / MTok.

**Fix.** Give each model version its own cache-hit rate:

- $0.10: Claude Sonnet 5.6, Sonnet 5.5
- $0.20: Claude Fable 5.2, Mythos 5.2, Opus 5.6, Opus 5.5, Sonnet 5
- $0.25: Claude Fable 5.1, Mythos 5.1
- $0.30: Claude Sonnet 4.6, 4.5, 4
- $0.50: Claude Opus 5, 4.8, 4.7, 4.6, 4.5
- $1: Claude Fable 5, Mythos 5
- $1.50: Claude Opus 4.1, Opus 4

A sheet built on multipliers needs a third value too, since Claude Opus 5.6, Opus 5.5, Sonnet 5.6 and Sonnet 5.5 use 0.05x.

**Related checks.** Claude Fable 5.2 and Mythos 5.2 also read at 0.025x, applied to a lower $8 input rate, with output at $40. Swapping a Fable model for the Mythos model of the same version changes no rate. The Mythos models are limited availability, open only to organizations verified through an Anthropic verification program such as the Cyber Verification Program; access is requested by applying to the program covering the use case.